**The 5.6 models and computer use**

With Claude Sonnet 5.6 or Claude Opus 5.6, computer use (Claude's desktop control tool) goes through the computer toolset. The earlier computer use tools, such as `computer_20251124`, return a 400 on both models, and this holds on Amazon Bedrock as well as on the Claude API. The entry to place in `tools` is:

```json
{"type": "computer_toolset_20260801"}
```